A signature mismatch on a filtered Activity Feed request on Claude Platform on AWS can come from unencoded brackets in the query string. Requests there are signed with AWS credentials, and the signature matches only if the brackets stay encoded. When you want `GET /v1/compliance/activities` to return nothing but Access Transparency events, which record Anthropic personnel viewing your data, write the optional filter exactly like this:

```text
activity_types%5B%5D=anthropic_access
```